Three scopes on an MCP server that introspects tokens mean three extra **Audience** mappers in the Keycloak realm for self-hosted Claude Managed Agents, one per client scope, alongside the mappers that hold the server's URL. Each extra mapper names an additional client in **Included Client Audience**. That client has **Standard Token Exchange** turned off and **Client authentication** turned on, and it is called the introspection client.